**My agent's jobs last longer than the provider's access tokens do. Won't the MCP connection be stuck with a dead token partway through?**

For an `mcp_oauth` credential stored in a vault, Claude Managed Agents (beta) handles expiry. Credentials are re-resolved periodically, including while a session runs, and that step refreshes the access token if it has expired.

The refresh can fail, though. When the refresh token is invalid or the OAuth server returns an irrecoverable error, the platform emits `vault_credential.refresh_failed`. Subscribe to that webhook event so your backend hears about it. To learn the cause, call `mcp_oauth_validate` on the credential, and its `status` tells you whether to retry or ask the user to authorize again.